**Q: Must I walk through every result of a Claude batch just to count the failures?**

No. The batch object in the Message Batches API carries its own tallies. When you retrieve a batch with the Anthropic Python SDK, its `request_counts` field tracks progress and outcomes:

```python
batch = client.messages.batches.retrieve(message_batch.id)

print(f"Processing: {batch.request_counts.processing}")
print(f"Succeeded: {batch.request_counts.succeeded}")
print(f"Errored: {batch.request_counts.errored}")
```

Here `client` is an `anthropic.Anthropic()` instance and `message_batch` is the batch you created. For your failure count, read `batch.request_counts.errored` once `batch.processing_status` is `"ended"`. The `succeeded` count gives the matching total of successes, and `processing` shows how many requests are still being worked on while the batch runs.